**`output_config` is a separate argument from `thinking`**

`output_config` is the Messages API argument that carries `effort`, the depth setting for adaptive thinking. In the Python SDK it sits beside `thinking`, and `thinking` holds the mode alone. This Claude Sonnet 4.6 call replaces one that passed `thinking={"type": "enabled", "budget_tokens": 10000}`, the extended thinking form with a fixed budget:

```python
client = anthropic.Anthropic()

response = client.messages.create(
    model="claude-sonnet-4-6",
    max_tokens=16000,
    thinking={"type": "adaptive"},
    output_config={"effort": "high"},
    messages=[{"role": "user", "content": prompt}],
)
```

`prompt` is the user's question as a string. The `model`, `max_tokens` and `messages` arguments are unchanged by the conversion.